**Design review questions for a Zoom transcription bot**

A reviewer can put these questions to a proposed bot. The answers come from the meeting-bots guide in the partner-built Zoom plugin for Claude, part of the anthropics/knowledge-work-plugins repository.

*Is the design built on the right SDK?* A transcription bot, like any bot that joins existing Zoom meetings, belongs on the Meeting SDK according to the guide. The Video SDK is its choice for a different case: custom video sessions you control, and BYOS recording.

*Could the Video SDK serve as a substitute?* The two join different things. The Video SDK joins Video SDK sessions, offers core video features, and fits custom video apps and telehealth. The Meeting SDK joins Zoom meetings, offers full meeting features, and fits meeting bots and recording.

*Does the bot notice who is in the meeting?* It should implement `IMeetingParticipantsCtrlEvent`, whose callbacks are `onUserJoin`, `onUserLeft` and `onHostChangeNotification`. The join handler in the guide looks like this:

```cpp
void onUserJoin(IList<unsigned int>* lstUserID, const wchar_t* strUserList) override {
    for (int i = 0; i < lstUserID->GetCount(); i++) {
        unsigned int userId = lstUserID->GetItem(i);
        auto userInfo = m_participantsCtrl->GetUserByUserID(userId);
        log("User joined: " + userInfo->GetUserName());

        // Subscribe to their video if needed
        subscribeToUserVideo(userId);
    }
}
```

*How will bots be assigned and watched as volume grows?* For assignments, the guide recommends a message queue and names Redis and RabbitMQ as examples. For health monitoring, it recommends heartbeat checks on the bot instances.